**Q: `thinking_mismatch_allowed` showed up in our logs on a successful Claude response. Did the model lose that reasoning?**

No, the block reached the model unchanged. That entry type appears in `input_transformations` when a request sent the beta header `thinking-binding-controls-2026-08-01` but no `block_binding` field, and came back without an error (possible on Claude Fable 5.1, for example). The Claude API still recorded the preserved-thinking check, which compares a replayed thinking block with the conversation that produced it, and it lists each failing block as `thinking_mismatch_allowed`. The header by itself leaves enforcement off and doesn't alter the model's input. Read the entry as evidence that your app edited something earlier in the conversation, and look at its `path` to see which block failed.